**How an Enterprise Organization Starts Using Claude Security**

Claude Security, from Anthropic, scans codebases for vulnerabilities and proposes fixes for them. The steps below follow a team from checking eligibility to reviewing results.

1. **Confirm the account type.** The public beta is for Claude Enterprise. Anthropic announced it on April 30, 2026, and made it open to all Claude Enterprise customers, so any organization on Claude Enterprise is eligible.

2. **Ask an admin to enable it.** Admins turn Claude Security on in the admin console. A developer or security engineer who wants to use the product needs an admin at the organization to take this step.

3. **Scan the code.** Claude Security looks through the codebase for vulnerabilities. A reported vulnerability is called a finding.

4. **Read each finding together with its patch.** For what it finds, Claude Security drafts a targeted patch, a code change directed at the reported problem. Each finding arrives with this proposed fix.

5. **Review the proposed fix.** The patch is a draft, and Anthropic describes it as a proposed fix for the team to review. In the example that accompanied the announcement, a finding page showed a Critical severity, what Claude found, and how to fix it.

As of the April 30, 2026 announcement, Claude Security carried a beta label. Anthropic's changelog listed it under the Security department and the Enterprise account type.